**Q: Which failures get another attempt automatically in the Anthropic Rust SDK, and does that apply equally to every method?**

**A:** Out of the box, the SDK (in beta) makes up to two retries, which means three attempts in total. The failures that it retries are:

- connection errors
- timeouts
- 408 Request Timeout
- 409 Conflict
- 429 Too Many Requests
- 5xx server errors

Not every method gets the whole list. Some create methods are treated more cautiously so that a retry doesn't produce duplicate resources. `client.messages().batches().create()` is one of them: the SDK tries it again only after a 429 or when it can't connect. A 5xx response on that call therefore isn't among its retry triggers. Use `max_retries()` on the client or on a single request if the default count doesn't suit you.